**What to hold steady so that a Claude prompt cache stays valid**

A system prompt whose text shifts, tools listed in a varying order, or changing content placed carelessly can each alter the bytes in the leading part of a Claude API request. Prompt caching is a prefix match, so such a difference invalidates everything after it. The remedies are to freeze the system prompt, make the tool order deterministic, and choose on purpose where volatile content goes.